A game studio's tools programmer has written translation rules for a port and wants to try them before converting the whole codebase. Step 2 of the Claude Code Migration Kit, run with `prompts/03-stress-test.md`, does this on a handful of nasty files. It combines a dual-translation bakeoff, in which one translator follows the rules and another never learns that they exist, with a pilot run of the production pipeline. The only surviving output is rule changes.

Step 3 then translates everything, using `prompts/04-translation-kickoff.md` and `scripts/queue_runner.mjs`. Each unit gets an implementer, two adversarial reviewers and a fixer, and the work is fanned out over a mechanical queue. She does not run the compiler yet, because it grades everything in Step 4.